**I have the developer role in our Claude Console org. Can I set up the OpenTelemetry export myself?**

Not with that role. In a Claude Console organization, adding an OpenTelemetry destination, or changing an existing one, takes the admin role. A destination is the configuration that tells the Claude API which OTLP endpoint should receive its spans and how to authenticate there.

The developer role does let you view destinations, so you can look at what is already configured. For a new destination or an edit, ask someone who holds the admin role, and give them the endpoint URL and the endpoint's credentials.